Voice input, meaning dictating prompts rather than typing them, is how most of the Claude Code team's coding gets done. The team gives a speed reason: you speak roughly 3× faster than you type. A second benefit follows from the first, since dictated prompts come out more detailed. In the Claude Code CLI, `/voice` plus holding the space bar starts dictation; voice is off by default and may be disabled by your organization's policy.